**Adding instructions while keeping Claude Code's built-in prompt (Claude Code Action v1.0)**

A v0.x workflow with `custom_instructions: "Follow our coding standards"` appended that text to the default prompt. To keep this behavior in Claude Code Action v1.0, the text has to be appended rather than substituted:

```yaml
- uses: anthropics/claude-code-action@v1
  with:
    claude_args: |
      --append-system-prompt "Follow our coding standards"
```

Using `--system-prompt` here would have a different effect, since that flag replaces the whole default system prompt. The flag that preserves Claude Code's built-in prompt, and the migration target for `custom_instructions`, is `--append-system-prompt`.